Model deprecations is the name of the Claude Platform page to open when checking on a model's status or its retirement. It lives at https://platform.claude.com/docs/en/about-claude/model-deprecations. A developer running Claude Mythos 5 (`claude-mythos-5` on the Claude API) would go there to learn if the model is still active and which retirement commitment covers it. Claude Mythos 5 was released on June 9, 2026, and it is available only to organizations verified through Anthropic's verification programs. The same lookup works for any other Claude model.